**Upgrading to a high-resolution-tier Claude model. Does my Python pre-resize call need new arguments?**

Yes. Anthropic's reference helper defaults to the standard tier (`max_edge=1568`, `max_tokens=1568`). High-resolution-tier models need `max_edge=2576` and `max_tokens=4784`.

```python
import math


def count_image_tokens(width: int, height: int) -> int:
    return math.ceil(width / 28) * math.ceil(height / 28)


def resized_size(
    width: int,
    height: int,
    max_edge: int = 1568,
    max_tokens: int = 1568,
) -> tuple[int, int]:
    def fits(w: int, h: int) -> bool:
        return (
            math.ceil(w / 28) * 28 <= max_edge
            and math.ceil(h / 28) * 28 <= max_edge
            and count_image_tokens(w, h) <= max_tokens
        )

    if fits(width, height):
        return (width, height)
    if height > width:
        resized_h, resized_w = resized_size(height, width, max_edge, max_tokens)
        return (resized_w, resized_h)

    aspect_ratio = width / height
    lo, hi = 1, width
    while lo + 1 < hi:
        mid = (lo + hi) // 2
        if fits(mid, max(round(mid / aspect_ratio), 1)):
            lo = mid
        else:
            hi = mid
    return (lo, max(round(lo / aspect_ratio), 1))


print(resized_size(1075, 1520, max_edge=2576, max_tokens=4784))  # (1075, 1520)
```

Here `max_edge` is the longest side allowed in pixels and `max_tokens` is the visual token budget. Getting your input dimensions back unchanged, as in this call, means the image already fits and you can skip the resize.